Third-party risk management, in the recommendations of Anthropic's guide "Zero Trust for AI Agents," should put two questions to suppliers: how they are preparing for accelerated exploit timelines, and whether they are scanning their own code. The guide frames this as applying to vendors the same expectations an organization applies when evaluating the security health of the dependencies its agent infrastructure loads.